**Q: Audio, video and screen share callbacks in `@zoom/rtms` all take the same three arguments, correct?**

Not quite: video takes four. In the SDK Quickstart from the partner-built Zoom plugin's RTMS skill, `onAudioData` and `onShareData` (screen share) receive `(buffer, timestamp, metadata)`. `onVideoData` inserts a `trackId` argument before `metadata`, so a handler copied from audio would read `trackId` where it expects `metadata`. The video buffer carries H.264 NAL units or JPG/PNG frames.

```javascript
client.onAudioData((buffer, timestamp, metadata) => {
  console.log(`Audio from ${metadata.userName}: ${buffer.length} bytes`);
});

client.onShareData((buffer, timestamp, metadata) => {
  console.log(`Screen share from ${metadata.userName}: ${buffer.length} bytes`);
});

client.onVideoData((buffer, timestamp, trackId, metadata) => {
  console.log(`Video from ${metadata.userName}: ${buffer.length} bytes`);
});
```